# Decision guide: finding the right Claude Cowork plugin

In Claude Cowork, a plugin packages several skills (each skill is one playbook) around a job. Which route to take depends on what you already know and what already exists.

**You don't know which plugin suits your work.** Start a new Cowork conversation and type:

```
/setup-cowork
```

This skill begins a short interview. Claude asks about the type of work you do and then suggests the plugin that would work best for your needs. You can add it right from chat and test it in that same conversation.

**Your job is a common knowledge-work role.** Anthropic publishes plugins for finance, legal, sales, marketing, customer support, product management and more. Every one is maintained as a starting point, which you can use off the shelf or customize for your team.

**You are tempted to build something.** Look in the Directory first, under **Customize → Plugins**. Your organization's admin may have already published plugins for your organization.

**No existing plugin fits your team's workflow.** Build your own by working with Cowork. It bundles the skills the workflow needs, includes any connectors the workflow depends on, and packages the result for easy installation into your instance of Cowork.

| Situation | Route |
|---|---|
| Unsure what fits | Run `/setup-cowork` |
| Common role such as sales or legal | Install or customize an Anthropic plugin |
| About to build | Check the Directory for admin-published plugins |
| Nothing fits | Build one with Cowork |